The team behind a warehouse-planning app already sends its ineligible customers' requests through one Google Cloud project on Claude Models on Google Cloud (Google managed). These are customers who don't meet Anthropic's criteria for zero data retention (ZDR). The project is linked to the company, and rebuilding it elsewhere would take weeks. Nobody has accepted the Platform Zero Data Retention terms yet.

Because acceptance is still ahead, a new project isn't the only route. The team can ask its Anthropic account team to keep ZDR off the existing linked project.

Two conditions come with this choice. The entire project then has to meet the 30-day data retention requirement of the models it uses, so the requirement applies to all of its traffic. The team must also have the account team's confirmation in hand before accepting the terms, since ZDR can cover every linked project and the company can't reverse it.